**A gateway rejects `thinking`, or you want thinking off, in Claude Code**

Two different needs call for two different Claude Code variables. To explicitly disable extended thinking on the Anthropic API, use `MAX_THINKING_TOKENS=0`. If instead a proxy or gateway rejects the `thinking` parameter itself, Claude Code can strip it from requests for main-conversation turns, subagent turns and the compaction summary; the variable for that is `CLAUDE_CODE_DISABLE_THINKING`, set to `1`. With that compatibility option, models that think by default may go on thinking.

```bash
# Explicitly disable extended thinking on the Anthropic API
export MAX_THINKING_TOKENS=0

# Proxy or gateway rejects the thinking parameter
export CLAUDE_CODE_DISABLE_THINKING=1
```